A tutoring marketplace needs exit buttons for its group sessions. A student should be able to step out alone, while the tutor running the session should be able to close it. The developer also wants to know where people land afterward.

The Zoom Meeting SDK has a separate method for each action, as shown in the Embed Meetings guide of the Zoom plugin in Anthropic's knowledge-work-plugins repository. A participant leaves with `client.leaveMeeting()`. `client.endMeeting()` ends the meeting and is for the host only.

```javascript
// Leave meeting (participant)
client.leaveMeeting();

// End meeting (host only)
client.endMeeting();
```

The student's button therefore calls the first method, and the second belongs on the screen of the tutor who hosts. In Client View, the SDK's full-page web mode, the user is redirected on leaving to the `leaveUrl` specified in `init()`, such as `leaveUrl: 'https://your-app.com/meeting-ended'`.